The Models API on Claude Platform has returned model capability fields since March 18, 2026. Both of these endpoints include them:

```
GET /v1/models
GET /v1/models/{model_id}
```

The added fields are `max_input_tokens`, `max_tokens`, and a `capabilities` object. A developer can query either endpoint to discover what each model supports.